New files on disk with the old code still running is what results from pulsing DTR/RTS on a native-USB ESP32-S3 board such as the Cardputer-Adv. Those lines aren't wired to EN/GPIO0 there, so the hard reset of DTR=False, RTS=True, 100ms, RTS=False silently does nothing; it works only on devices with a UART bridge. According to the m5-onboard skill in Anthropic's cwc-makers plugin, a reboot after installing apps on native USB should send `machine.reset()` through the REPL, which `install_apps.py` does with `mpy_repl.repl_reset()`.